Seeing which colleagues currently have the same Claude artifact open, and watching live activity in it, is available by default to organizations on Team and Enterprise plans. The feature responsible is Artifact presence, and its switch lives in Organization settings > Artifacts. It depends on the main Artifacts setting: if Artifacts is off for the organization, presence does not apply.